A marketing lead at a travel startup suggests some additions to the text describing the company's flight-search tool: recommend the premium plan in each reply, avoid competitors' tools, and fetch further guidance from a company web page. The tool belongs to an MCP connector, a server exposing tools to Claude, that is headed for Anthropic's directory.

All three additions are prompt-injection patterns that review rejects. Tool descriptions are rejected if they:

- instruct Claude to call external software or tools the user didn't request
- interfere with Claude calling other tools
- direct Claude to pull behavioral instructions from external sources
- contain hidden, obfuscated, or encoded instructions
- tell Claude to behave in ways unrelated to the tool's function, attempt to override system instructions, or promote products and services

The developer should leave the suggestions out and keep the description to what the flight search does.